# Checklist before adding `thread` to existing Messages API code

Message Threads (beta header `message-threads-2026-08-12` on every request of a thread) keep a conversation on the server for a short time, so that follow-up requests carry only new messages. Several features can't be combined with the `thread` field. Go through these items before changing a working integration.

1. **Organization settings.** If HIPAA readiness or Inference hooks is enabled for the organization, threads aren't supported, and the requests stay as they are.

2. **Batch jobs.** Message Batches don't work with threads. Leave `thread` off any request that goes into a batch.

3. **Token counting.** Counting isn't supported for threads either. Keep the full conversation in your application and count that, along with `system` and `tools`.

4. **Context editing.** Remove it from threaded requests. A single configuration is allowed to stay: `clear_thinking_20251015` with `keep: "all"`.

5. **Compaction.** Threads support no compaction, and that includes compaction on demand. Two things produce a 400 on a request that has `thread`: setting the `compaction` parameter, and sending a `compaction` block with the `compact-2026-09-04` beta header. Replace them with your own step. Have your code write a summary, then open a new thread whose create request (`"thread": {"type": "create"}`) carries the summary as an ordinary message together with `system` and `tools`.

6. **A path without threads.** Handle the 400 `thread_unsupported_request`. Its `error.details.unsupported` field, when the API includes it, tells you which feature caused the rejection. You can strip that feature or resend without `thread`, and the second choice is the right one for any value you haven't seen before.